# Side by side: Messages API streaming and Claude Managed Agents event deltas

Developers who know Messages API streaming often expect Claude Managed Agents previews (beta header `managed-agents-2026-04-01`) to look the same. The wire formats differ on purpose, and a Messages API accumulator will not carry over unchanged.

| Expectation from the Messages API | What a previewed `agent.message` sends |
|---|---|
| A delta type of `content_block_delta` | A delta type of `content_delta` |
| Start and stop events for each content block | None |
| A stop event for the streamed item | None; one `event_start`, then only `event_delta` events |

Without block boundaries, each delta locates itself. Its `event_id` identifies the event being extended, and `delta.index` identifies the content block:

```json
{"type": "event_delta", "event_id": "sevt_01abc...", "delta": {"type": "content_delta", "index": 0, "content": {"type": "text", "text": "Here is the summary"}}}
```

The boundaries come from the surrounding session events. One `session.status_running` opens the turn. When the turn completes normally and `agent.message` previews are on, every model request yields `span.model_request_start`, then `event_start`, then one `event_delta` per text fragment, then the buffered (complete) `agent.message`, and finally `span.model_request_end`.

There are two ways to replace the old accumulator. Each SDK that supports event deltas ships an accumulator helper that does the `index` bookkeeping (the field is `Index` in C# and Go). When custom bookkeeping is required, a manual pattern works in any language: keep preview text in a temporary map keyed by `(event_id, index)`, regard the buffered event as the record, and reconcile the two for every model request.